Switch a Claude API workload to another model, and the latency gains measured on the old one become estimates. A measured latency search, which weighs many changes on the project's eval, responds by running its sets of changes on the model, effort and thinking configurations it carries forward. Until the precise configuration with those changes on has been measured, it does not count. This is the search's rule for a stack, meaning several changes applied together.